**Where the profiles and the cursor sit in the response**

Code that parses a Claude API list of user profiles has two top-level fields to read. The profiles themselves, as `UserProfile` objects, are in an array, and that array is named `data`. The cursor for the following page, a string or `null`, is named `next_page`. This shape comes from `GET /v1/user_profiles`, the List User Profiles endpoint, whose requests may optionally include the `anthropic-workspace-id` and `anthropic-version` headers.